No request that your application sends will raise how many threads a workflow run uses at once, how many it creates in total, how long it lives, or how many runs one session holds open. A team processing hundreds of documents with Claude Managed Agents (beta) has to plan around those values, because they are the server-set limits on dynamic workflow runs, the jobs that an agent starts in order to divide large work among threads. Only the agent has any influence here: it may pick a lifetime below the 24-hour default.